**Q: How do I get Claude to go straight into the summary with no introductory sentence?**

Say so in the prompt. The first best practice in the Claude Cookbook guide "Summarization with Claude" (August 2024) is to craft clear and specific prompts and to constrain the output with instructions such as "don't preamble". A preamble is the lead-in text that comes before the content you asked for. A prompt that applies the advice could read:

```text
Summarize the legal document below in five bullet points. Don't preamble.
```

Here the request names the document type and the format, and the final instruction constrains what surrounds the summary. If results still miss, the guide suggests refining the prompt to address the specific issue, such as conciseness or completeness.